Two new return addresses are on the sprint board for a live car-wash subscription service: `https://fleet.example.com/callback` and `https://example.net/callback`. The homepage is on `example.com`, and no existing address uses `example.net`. The release manager asks which one could slow things down.

In Sign in with Claude (beta), these are redirect URIs, and the domain decides whether adding one starts a review of the live OAuth app. The first falls under the same proven domain as the homepage, so it starts none. Sharing a proven domain with an already registered redirect URI works the same way. The second is on another domain and does start a review.

Both additions need the new URI and the homepage on a proven domain, so `example.net` must be proven first. During the review, people can usually still sign in but see the homepage's hostname instead of the app's name and logo.